Two Python services that call Claude with different major versions of the `anthropic` package can end up on different API versions. All Claude API requests use an API version. With the Anthropic Python SDK, that version is the one that was current at the time the installed major version came out. What fixes the API version for each service is therefore its SDK major version.